A platform engineer named Hana routes her team's Claude Code traffic through a custom proxy. She wrote logging around two headers, `x-claude-code-request-class` and `x-claude-code-compaction`, which she had seen on a direct connection, and she wants them at the proxy as well.

These are Claude Code's gateway hint headers. Claude Code sends them by default on a direct connection to the Anthropic API. For a custom proxy, or a third-party provider such as Amazon Bedrock or Claude Platform on AWS, Hana sets `CLAUDE_CODE_GATEWAY_HINT_HEADERS` to `1`:

```bash
export CLAUDE_CODE_GATEWAY_HINT_HEADERS=1
claude
```

The value `0` does the opposite and reaches further: it stops the headers on every connection, direct Anthropic API connections included. The variable requires Claude Code v2.1.273 or later.